On a feedback board for a construction-bidding assistant built on Claude, three tickets look unrelated. One contractor wants a model that requires 30-day data retention. A second wants a say in who holds its safety data. A third would like its own staff, or the vendor's, to look at whatever safety monitoring flags.

All three point to one feature: Enterprise Frontier Safeguards (EFS) offered to your customers, currently in beta. It fits when you serve Claude to customers who want models that require 30-day data retention, who want to choose the holder of their safety data, or who want review done by your team or theirs rather than Anthropic's. Under EFS, an eligible customer's safety data goes to a bucket that the vendor or the customer holds, and the holder does the reviewing. The vendor needs Anthropic's approval before offering it.